**Q: Our harness regenerates the system prompt each turn and compacts old messages client-side. Is that safe on Claude Fable 5.2?**

It isn't. On Claude Fable 5.2, a change to earlier content invalidates the thinking blocks that come after it. Editing previous messages counts, and so does rebuilding `system` or `tools` between requests, or compacting the conversation on the client.

What happens next depends on `prefix_mismatch_behavior`. With the default, `"error"`, a later request that includes an invalidated block gets a 400 error. With `"drop_block"`, the API removes the block instead. Treat `"drop_block"` as a stopgap while you fix the edits, because dropping blocks can raise output tokens. The lasting fix is an append-only history, with `system` and `tools` frozen at session start.